**My upload target uses form fields, and I pack plenty into `requestState`. How much can Claude handle?**

For Claude connector uploads under the experimental MCP files extension (`io.modelcontextprotocol/files`), the form of an upload target can have 32 fields. Field names can be up to 128 bytes and values up to 8,192 bytes, with 65,536 bytes in all. If the form exceeds any of these, Claude refuses the upload request, the response in which your server asks Claude to send the file.

`requestState`, the value that your server returns from an upload's first call and receives back in the second, should stay under 32,000 ASCII characters. Claude can refuse the upload request when it is longer.